A startup's cofounder reviews the Snowflake bill and wonders whether every tiny lookup her tool runs is charged as a full minute of compute.

Not each one. The Snowflake SQL API v2 reference in the snowflake-api skill of Anthropic's claude-tag-plugins repository explains that a warehouse is billed per second while it is running, with a 60-second minimum each time it starts or resumes. Auto-resume from a suspended state counts as a resume. Queries on a warehouse that is already running do not each incur the minimum.

A suspended warehouse auto-resumes on the first query and auto-suspends after idle. A lookup that wakes it therefore triggers the 60-second minimum, while follow-up queries sent while it still runs do not. For metadata queries and small scans, the reference recommends an `XSMALL` warehouse.